**Can't my Agent Skill just fetch a missing library on the fly? I call it through the Claude API, and I figured a quick install step at the top would cover it.**

That install step won't work there. Skills run in a code execution environment, and on the Claude API that environment has no network access and no runtime package installation. A script that depends on downloading a library has nothing to download from.

Two things belong in your authoring routine instead. First, list every required package in `SKILL.md`, the Skill's main instruction file. Second, check the code execution tool documentation to verify that each of those packages is available. The limitation is platform-specific: on claude.ai, a Skill's environment can install packages from npm and PyPI.